The top mean F1 on Anthropic's internal defect-search benchmark, run on Claude Managed Agents, was 0.909 at $563 per run. The next two were 0.877 at $378 and 0.866 at $357. All three belong to one model running without subagents: Claude Fable 5.2 at `high`, `medium` and `low` effort respectively, measured before release. Even its `low` result beat Claude Opus 5.5 alone at `medium` and at `high`. The lead came at a price between 1.5 and 2.8 times what those Claude Opus 5.5 runs cost.